Every morning, Ingrid starts containers by hand for Claude Code work that waited overnight, pasting the same registration credential into each one. She would like machines to start when work is waiting, without that credential sitting on all of them.

The orchestrator in a self-hosted Agent Proxy setup fits this job. It is optional, and recommended. It holds the environment secret, the credential that registers runners. A runner is a pod, VM, or container that registers with Anthropic and takes a session. The orchestrator starts a runner for each session that is queued with no runner available, which replaces her morning routine.

Placement decides the second half of her wish. The environment secret stays off the runners when each runner starts on a different host from the orchestrator, so Ingrid gives the orchestrator its own host.